To finish a reorganization faster, a platform engineer at an insurance company fires off ten parallel requests, each clearing a different team's installation setting on the same Plugin. Some succeed, and others return `503` without changing anything.

She is using Remove Plugin Installation Setting (`DELETE /v1/organizations/plugins/{plugin_id}/installation_settings/{target}`) in the Claude Enterprise Plugins API. Every removal counts as an installation-setting write for that Plugin, and those writes are meant to be sent one at a time. When several reach the server together for one Plugin, it processes them in sequence and may answer some with `503` and the header `x-should-retry: true` rather than applying them.

The fix is to replace the parallel batch with a loop that sends each write for the Plugin only after the previous one has been answered. Any removal rejected this way can be resent after a second or two.